A general contractor spends his days on job sites and rarely sits down at a desk. Messages about inspections and meeting times pile up, and he has no spare minutes to type out a request for each one. He asks whether any Claude product gets going before he tells it to.

Claude Duet fits that description. Anthropic calls it a proactive agent: it checks connected tools, such as a user's email and calendar, and picks up tasks without waiting to be asked. The contractor's inbox and schedule are the kinds of tools it looks at once they are connected. Anthropic says Claude Duet is built to check with the user before important actions, like sending an email or making a purchase, though it won't always ask first, for example when it runs a task the user has scheduled.